**Q: I'm new to Claude Code skills. My folder name is plain ASCII, but I pasted the `name:` value into `SKILL.md` from a web page, and typing that name does nothing. Did the skill fail to load?**

It still loaded. The pasted text probably carried a character Claude Code refuses, such as a no-break space or a zero-width space. When refused characters appear only in the frontmatter `name` (the YAML field at the top of `SKILL.md`), Claude Code loads the skill, but the `/` menu leaves out that `name` value and typing it doesn't invoke the skill.

Edit the `name:` line and remove the offending characters. In a personal or project skill directory, the directory name also invokes the skill, so you can use that command in the meantime.